**Q: Am I right that Claude can queue up a Oneteam announcement for later and send it to only part of the company?**

Yes. With the Oneteam connector, Claude can either publish an organisation message or schedule it, and the message can go to everyone or to a targeted audience. The connector also works on the reading side: Claude can read the social feed, search it, and pull the comments and replies on any post in order to analyze how people responded. Oneteam groups these abilities under feed and messaging, and the relevant tools include `create_organisation_message`, `get_feed_messages` and `get_message_comments`.